Priya leads a small backend team. Every Friday she reads the week's commits, writes a summary, and pastes it into a shared Google Doc. She looked at scripting the last step and gave up at the thought of wiring up an API.

Claude Code's Chrome integration removes that step. It connects Claude Code to the Claude in Chrome browser extension, and Claude shares the browser's login state, so it reaches a document Priya is already signed into. She starts a session with `claude --chrome` and asks:

```text
Draft a project update based on the recent commits and add it to my
Google Doc at docs.google.com/document/d/abc123
```

Claude opens the document, clicks into the editor, and types the content, with no API setup. The integration needs a direct Anthropic plan (Pro, Max, Ultra, Team, or Enterprise), sign-in with `/login`, and extension version 1.0.36 or later.